**I'm running a batch of evals with skill-creator and figured I'd fill in the token counts and durations at the very end, once every subagent is done. They'll be logged somewhere I can look up later, right?**

No, and waiting would lose them. According to the schemas reference (`schemas.md`) for Anthropic's skill-creator skill, the values `total_tokens` and `duration_ms` arrive in the task notification that appears when a subagent task completes. They are not persisted anywhere else and cannot be recovered after the fact. Save both numbers immediately, as each notification comes in, for that run's `timing.json`, the file at `<run-dir>/timing.json` that holds wall clock timing for the run.